A cricket-statistics bot tucks its conversation summary into the first surviving message as the opening content block. The Claude API accepts this, but the developer's offline comparison of captured requests says nothing about the recent turns.

The comparison tool is `prefix_diff.py`, the script used in preserved-thinking migration to compare captured requests. For on-demand compaction (beta `compact-2026-09-04`), the API takes the `compaction` block in two forms, while the script checks the kept turns in only one: the block as an `assistant` message of its own. In Python:

```python
messages = [{"role": "assistant", "content": [compaction_block]}, *kept_turns]
```

In that form, the script compares the kept turns against the earlier request by aligning on a kept thinking block that both requests carry. The bot's capture therefore needs an earlier request that shares such a block.